**Our sales team fills out RFPs, but also lots of security questionnaires and DDQs. Does the Loopio plugin for Claude only handle RFPs, and can we tell where its answers came from?**

It covers all three document types. Under the heading "Faster Responses," Loopio's Claude Marketplace listing says the plugin helps you answer entire RFPs (requests for proposal), security questionnaires and DDQs more quickly by building responses from approved content. The listing adds that you can follow progress as the work runs and review the results afterward. On your second question, Loopio states that the plugin gives you visibility into the content sources that answers are drawn from, and its tool list includes `list_generate_answer_sources`. The plugin works only with an active Loopio subscription.